A developer at an event-ticketing company generated certificates on a throwaway virtual machine so Claude could reach the seating-chart MCP server. He is about to delete the machine and asks which files still matter.

In a manual deployment (`setup.enabled: false`) of the Anthropic Helm chart for MCP tunnels, a research preview on Claude Platform, the two files of his certificate authority (CA) go to different places. The certificate, `data/ca.crt`, gets registered in the Claude Console. The private key, `data/ca.key`, stays with him and belongs in durable, secure storage.

Renewal is the reason to keep the key. The server certificate `data/tls.crt` is signed by this CA, with `-days 90` in the standard OpenSSL command, and signing its replacement requires `data/ca.key`. Manual mode has no cert-renew CronJob to do that for him. He should copy the key off the machine before deleting it.